An extraction job that insists on a tool call in every request, and that receives HTTP 400 from Claude Sonnet 5.6, has a suspect worth checking early. Requiring the model to invoke a tool, with no option to reply in plain text, is among the request settings that `claude-sonnet-5-6` may reject with that status. The name for this setting is forced tool use, and the model's migration guide deals with it alongside prefill and sampling parameters.